"Actually, can you quote oak instead of maple too?" a customer types into a cabinet maker's chat, while the agent is still waiting on a lumber supplier's sluggish pricing system. The developer wants that second message handled right away, and she wants the agent to carry on drafting the cut list in the meantime.

The feature that fits is async tools in Claude Managed Agents. With async tools, the agent keeps working and responds to your messages while its tool calls run. For the cabinet shop, the slow pricing lookup proceeds as a tool call, and during that time the agent can acknowledge the request for oak and continue with the parts of the job that do not depend on the supplier's price.